Since Claude Tag read-only mode lets certain manual changes to Claude Tag Bundles through, a pipeline can watch for them. Bundles give Claude access to things such as repositories, and the pipeline is the scripts or Terraform configuration calling the Claude Tag API (beta, Claude Enterprise only). Have it compare four things on each Bundle with the values it set: repositories, plugins, credentials, and domains. The check is partial and catches only some of the permitted changes.